Returning from leave, Marcus opens the settings for his Claude Code cloud environments and can't find the network options he remembers choosing. He had saved one environment as **Trusted** and two as **Custom**, but the **Network access** selector offers only **None**, **Limited**, and **Full**. He worries that his sessions have lost access.

An environment saved as **Trusted** or **Custom** keeps reaching the same hosts, so he has nothing to rebuild. What differs is how each one opens in the dialog:

- His **Trusted** environment opens as **Limited** with **Allow package managers** checked.
- His **Custom** environment with a list of company hosts opens as **Limited**, with its **Allowed domains** list and the **Allow package managers** checkbox as he set them.
- His other **Custom** environment, whose list contained a bare `*`, opens as **Full**.